**Allowing keys from named organizations only**

You may want Claude Code cloud sessions to accept API keys from your Claude Console organization without accepting keys from every organization. A named list handles this, and its entries also apply to code execution in Claude chats, Claude Tag, and Cowork cloud sessions. Since malicious code running in a sandbox could send data to any listed organization, leave out those you don't trust. The list is called **Trusted organizations for sandboxes**, and it is usable when your plan's **Capabilities** page displays it.